Goodwill earned by being easy to work with has more value than victory in a dispute about a single bug, according to Anthropic. For that reason, someone whose vulnerability report is turned down by a project's maintainer should accept the outcome. Anthropic states this as the rule "Defer to the maintainer's judgment" in its article "Preparing your security program for AI-accelerated offense."